According to HubSpot, a catering company's deal has been quiet for three weeks, yet the owner remembers emailing and meeting the client recently. Is the deal dead, or is the record just behind? The crm-autopilot skill in Anthropic's Small Business plugin handles a similar case in its made-up cleanup example. There the deal's `notes_last_updated` date is 22 days old, so it looks stale. The skill compares that date with recent emails and calendar meetings and finds two newer items: an Apr 18 email titled "Re: Acme pricing" and an Apr 20 meeting titled "Acme — legal review walkthrough." Neither was ever logged to HubSpot.

Its proposal is to log both as activities on the deal, since they show contact more recent than the record does. The logging happens only after the user approves that item.